**Inbound IPv4: 160.79.104.0/23 and 153.61.224.0/22**

These two blocks make up the IPv4 part of Anthropic's inbound addresses, meaning the addresses that a customer's network connects to. They serve the Claude API, Claude Console and claude.ai, including Team and Enterprise plans.

```text
160.79.104.0/23
153.61.224.0/22
```

A network that restricts outgoing traffic has to allow connections to both blocks. The ranges don't apply to API requests sent through Claude Platform on AWS or Claude Models on Google Cloud (Anthropic managed), because those requests go to the cloud provider's endpoint.